**I've never written code. If I use Replit through Claude, can I keep changing my app just by chatting, and see it while it's being made?**

Yes on both counts, according to Replit's listing in the Claude marketplace, which states "No coding experience required." With Replit's MCP server, the piece that links Claude to Replit, you can iterate on your app conversationally, describing each change in natural language. A live preview URL is available as the app builds, so you can look at it during the build. You can also put questions about your project to Replit Agent, the agent that powers the server.